**Turn off risk detection** and `serve: false` disable the session review feature of self-hosted Claude Managed Agents at different levels. The first is a console option under **More actions**, and it stops the checks. The second goes under `risk_detection` in the settings file and, once the change is applied, turns the feature off on the server too. Before the server-level change, resume any paused agents that you want running again, because the console can't resume them afterward.